**Replacing an old Admin API key can change its reach**

If you swap an older Admin API key for a fresh one made in the Claude Console or claude.ai, check what the replacement can access. Since December 8, 2026, new keys from those two places have been scoped to a single organization, whereas older keys retained whatever access they already had. This rule came with the Centralized Management release, when that feature exited beta.